**Q: I've done SEO for years and mostly work from data I export out of Search Console. I assume I can keep doing that with Google Search Console by PaidSync.ai rather than connecting anything live. Correct?**

Yes, that's correct. Google Search Console by PaidSync.ai, a plugin in the Claude marketplace, has two ways of working according to its listing, and one is from your own Search Console exports. The other is live, through the PaidSync connector that is bundled with the plugin. The listing offers these as alternatives: "Work from your Search Console exports, or live through the bundled PaidSync connector."